### `evaluated_permission` as the gate on tool execution

`evaluated_permission` must be inspected before a Claude Managed Agents client executes a custom tool. An `agent.custom_tool_use` event is not in itself permission to run. With `"allow"`, the tool can start immediately. With `"ask"`, it waits for approval. A denied call is never run. Python support for permission policies on custom tools begins with `anthropic` 2.19.0. Both helper functions below are written by the developer, and an `"ask"` call also needs a `user.tool_confirmation` sent before the tool starts.

```python
if event.evaluated_permission == "allow":
    run = True
elif event.evaluated_permission == "ask":
    run = approved_by_user(event.name, event.input)
else:
    run = False  # never reaches call_tool
```